The User Profiles API is part of Anthropic's Claude platform, served under the `/v1/user_profiles` path. It is meant for platforms that call Claude on behalf of their own customers. Such a platform registers each end customer it serves as a user profile, and each request it then makes can name the customer that the request is for.